**Which scope adds a plugin to a Claude Tag Bundle?**

Adding a plugin to a Claude Tag Bundle takes just one scope on an Enterprise Admin API key. A Bundle supplies Claude with tools in Slack, and its plugins bring in skills, hooks and MCP servers. In the beta Claude Tag API, which only Claude Enterprise organizations can use, this Python SDK call replaces a Bundle's whole plugin list:

```python
client = anthropic.Anthropic()

result = client.beta.organization.claude_tag.bundles.plugins.update(
    "capp_011CZkZjLP1cWxj5EtMmdgbq",
    plugin_ids=["plugin_01Hq3vX8kZcN2mB7pR4tY9wL", "plugin_01Mr2wP7sU3aJ8vX5cY6nS9t"],
)
```

The key needs no read scope to make that addition. The single scope that authorizes it is `write:claude_tag`.